When a developer edits the system prompt of a stored agent in Claude Managed Agents, the earlier definition is not overwritten. The changed configuration arrives as a new version, and the previous version keeps its original content. This happens because the agent object, which carries the model, system prompt and tools, is immutable per version. The rule applies to updates that actually change the agent, such as a Java SDK call to `client.beta().agents().update(...)` with different system text.